A screenwriting app on Claude Opus 4.1 has the model call a custom `save_scene` tool, and the developer opted into finer streaming for tool calls by sending the `fine-grained-tool-streaming-2025-05-14` beta header. He is now porting the app to Claude Opus 5.6 and wants to keep that behavior.

On Claude Opus 5.6, fine-grained tool streaming moves from the request header to the tool. Code coming from Claude Opus 4.5 or 4.1 replaces the header with `eager_input_streaming: true` on each user-defined tool that needs it, so he sets it on `save_scene` alone. Because this edits `tools`, he applies it in new conversations.

After the swap, he checks what else the request uses. Once a request relies on no beta feature, it should be sent with the SDK's standard Messages method.